**I want an alert when Claude Code hits a 529 overloaded response. I assume the StopFailure error type is something like "overloaded"?**

There is no such value. Claude Code reports an HTTP `529` overloaded response to a `StopFailure` hook (the event that runs when an API error ends a turn) as `server_error`, so that is the value to match on. The `error` field always holds one of these eleven types:

- `rate_limit`
- `authentication_failed`
- `oauth_org_not_allowed`
- `account_on_hold`
- `billing_error`
- `invalid_request`
- `model_not_found`
- `server_error`
- `max_output_tokens`
- `cloud_credential_error`
- `unknown`

Because the matcher filters on `error`, setting it to `server_error` runs your alert for 529 responses along with any other failure of that type.